Claude Mythos 5.2 is offered through Amazon Bedrock in AWS GovCloud (US), where its stated use is to find and fix vulnerabilities. Access carries conditions: according to Anthropic's November 30, 2026 announcement, it is for U.S. public sector security teams that are both eligible and verified. A team applies for access through Anthropic's Cyber Verification Program.